**Q: Can I open a connected tool in Claude without typing a prompt first? I think I read that somewhere.**

You read correctly. Anthropic's changelog entry on interactive connectors, the update that lets a supporting connector open its whole tool in Claude, says you can open a connected tool directly with no prompt at all. The same update adds pinning: the tools you use most can be pinned to your sidebar and to the + menu, which keeps them within reach. According to the changelog, the update was rolling out on the web and in the Claude desktop app, and you see it once your account has the new Claude.